**Q: Our team has several skills set up in Claude Cowork. A coworker told me every prompt has to name the skills and their order. True?**

Not with Claude Fable 5, according to Anthropic. A skill teaches Claude a procedure your team uses, such as how you build a report, format a deck or run an analysis. Anthropic says you don't need to state which skills to use or in what order.

A request like "put together the quarterly review the way we always do it" is enough, and Claude Fable 5 picks the right skills at the right moment. Anthropic's guide to the model in Claude Cowork calls this "delegating the procedure."